**I have the Admin role on our Enterprise plan, but On-call isn't in my Code sidebar. Is something broken?**

Nothing is broken. On the Enterprise plan, the built-in **Admin** role doesn't grant access to Claude Tag on-call, the feature that has Claude work incidents with your team in Slack. Only two kinds of member can open `claude.ai/oncall` and run setup: an Owner, or a Claude Tag admin. A Claude Tag admin is a member whose custom role sets **Claude Tag Admin** to **Can manage**.

Everyone else, including members with the built-in Admin role and channel managers, doesn't see **On-call** in the **Code** sidebar and can't open setup. To run it yourself, you'd need to be an Owner or hold a custom role with that setting.